Checking saved notes before starting work is part of the protocol for the Claude API's memory tool: with `memory_20250818`, the API automatically injects a system prompt that tells the model to view its memory directory first. Logged runs in the Claude Cookbook's March 2026 context engineering notebook show this order. Both the initial research session and the follow-up session with an empty directory made no `search_files` or `read_file` call (the notebook's research tools) until turn 2 or later. Their opening call went to the memory tool, and it was `view /memories`.